A nutrition coach prepares for a session with a man who has been tracking his meals and blood sugar. She wants to review his week beforehand, and she spots a dinner that looks entered with the wrong portion. She wonders whether she can view his records in Claude and correct the entry for him.

The Levels connector permits the first and rules out the second. It brings data from Levels, the service linking a continuous glucose monitor, food logs and lab results, into Claude. Coaches can use it to read data for Clients who have consented, so her review depends on his consent. Coaches can never change a Client's data, so the dinner stays as it is on her side. The Client is able to fix it himself, since a Levels user can edit or delete any of their Logs through the connector.